**From a long slide deck to something reps can scan**

Hana, a revenue operations analyst, maintains a forty-slide deck about competitors. Reps complain that they cannot find anything in it, and she wants one screen listing every rival with detail underneath.

Claude can build a React-based competitive intelligence dashboard with a list view of all competitors and a detailed battlecard, meaning a selling guide against one rival, for each. The prompt can also dictate the look. After Claude has analyzed her lost deals, Hana writes:

```
Then, build a React-based competitive intelligence dashboard with a list view showing all three competitors and detailed battlecards for each. Build it like a modern analytics dashboard - clean, flat, metric-dense, with that tech meets creative minimalism. Think calculator app but for competitive intelligence.
```

The first sentence sets the structure and the technology, while the rest describes the visual style she wants.